A researcher's project has collected warning rules over a semester. Some she wants to tweak, one she never wants to see again, and first she needs an overview of everything that is there.

Hookify plugin rules are plain markdown files matching `.claude/hookify.*.local.md`, so she can edit them manually as well as through the interactive configure command. The configure command only enables or disables a rule; to remove a rule permanently, she deletes its `.local.md` file. For instance, deleting `.claude/hookify.warn-rm.local.md` removes that rule for good, while setting `enabled: false` in it keeps it for later. To see all configured rules before deciding, she runs:

```
/hookify:list
```